After moving a code review bot to one of Claude's latest models, a developer wants to retune its instructions. His bookmarks hold a pile of old forum tips, and he is unsure which ones to trust or where to begin.

The recommended starting point is the Claude docs page "Prompting best practices":

```
https://platform.claude.com/docs/en/build-with-claude/prompt-engineering/claude-prompting-best-practices
```

Two things make it fit his case. It is the living reference for all Claude prompting techniques, from clarity and examples through XML structuring, role prompting, thinking and prompt chaining. It also carries model-specific tuning guidance for Claude's latest models, which is what someone retuning after a model change needs.

He can look up the guidance for the model that his bot now uses, revise the review prompt accordingly, and rerun his tests to see whether the bot meets its success criteria.